**Shortening a long conversation without invalidating Claude's reasoning**

A client that rewrites earlier turns to save space invalidates the thinking blocks after the edit on Claude models with preserved thinking, including Claude Sonnet 5.5 and Claude Mythos 5.2. These models verify that replayed thinking matches the conversation that produced it. Letting the Claude API do the shortening is the preferred approach, through server-side compaction or context editing. One limit applies: a threshold compaction block restarts the check only for `messages`, so changing `system` or `tools` is still an edit that the check detects.